After a colleague changed her surname and got a new work address, Gabriela noticed that the colleague's custom tools had vanished from the Claude for Office add-in. Gabriela maintains the table that maps people to their settings, and she had keyed it on email.

The fix is to key it on the `oid` claim. When the manifest sets `entra_sso=1`, the add-in sends the user's Entra token to the bootstrap endpoint, the admin-hosted service that returns per-user configuration. That token contains `oid`, the user's stable object ID. The bootstrap command in the `claude-for-msft-365-install` plugin names `oid` as the lookup key because the email claims, `upn` and `preferred_username`, can change while `oid` doesn't.

Gabriela rebuilds her table with one `oid` per person. Her handler validates the token first, then reads `oid` and looks up the row.